**`bubblewrap` and `socat` on Linux hosts for Claude Desktop SSH remote sessions**

`bubblewrap` and `socat` are the packages that Claude Code's sandbox needs on a Linux host. Install them if your Claude Desktop policy has a sandbox or the host's managed settings turn one on. Without either package, the sandbox can't start, and shell commands run outside it unless a setting requires the sandbox. Check the host first: installing both can make every sandboxed shell command fail where user namespaces aren't allowed or users' logins map to a confined SELinux user.